**The three tools of the reminder project in "Claude with Amazon Bedrock"**

Tool use lets Claude ask an application to run a function on its behalf. The Claude Academy course "Claude with Amazon Bedrock" teaches it through a Python notebook project that sets reminders, and the finished project offers Claude three tools: `get_current_datetime`, `add_duration_to_datetime` and `set_reminder`.

The first tool returns the current date and time. The second, `add_duration_to_datetime`, does date arithmetic, with branches for various time units such as "seconds", "days" and "months". It exists as a tool because the course describes adding a duration to a date and time as something Claude isn't perfect at, so the calculation is handed to code. The third, `set_reminder`, creates reminders. The implementation provided in the course only prints output, although it could be extended to integrate with an actual reminder system.

A tool in this project has two parts. One is the Python function that does the work. The other is a corresponding JSON schema, which defines the parameters that the function expects and the type of each. The course supplies both parts for `add_duration_to_datetime` and `set_reminder`, so the learner only has to connect them.

Connecting a tool to a setup that already works takes two steps. Its schema goes into the tools array that is sent to Claude, and its name gets a case in the routing function, which is the function that receives a tool name and runs the matching code. The course builds that foundation around `get_current_datetime` first and then adds the other two tools in this way.